An operations engineer, Rafael, is deciding what his chatbot should do when its tool server dies in the middle of a question. His first draft hands every exception to Claude as a failed result, including lost connections.

The TypeScript client in the Model Context Protocol (MCP) tutorial "Build an MCP client" (docs version 2026-07-28) draws a line here. A `ProtocolError`, which `callTool` throws when the server rejects a call or the result doesn't match the tool's output schema, goes back to Claude. Any other thrown error, such as a closed connection or a timeout, ends the query and is shown to the user. One line in the `catch` block around `callTool` makes the split:

```typescript
if (!(error instanceof ProtocolError)) throw error;
```

The chat loop catches the rethrown error and prints it:

```typescript
console.log(`\nError: ${e instanceof Error ? e.message : String(e)}`);
```